The rendering guide `claude-artifact.md`, part of the `k12-lesson-plan-creation` skill in Anthropic's GitHub repository anthropics/k12-teacher-skills, tells Claude how to lay out lesson handouts as pages on a Design canvas. It assumes those pages will be printed in black and white and often photocopied. Color may appear, but nothing may depend on it. Every page needs a plain white (#ffffff) background and a print margin. Titles and table headers are set in dark text, never as white text on a filled bar, because such a bar photocopies as a black block.